**From a failed trigger query to the right revision**

Suppose an agent loads an Agent Skill for prompts labeled as ones it should ignore. Stating what the skill does not do, or marking where it ends and adjacent capabilities begin, addresses this, since false triggers suggest an overly broad `description`. In the opposite case, the agent skips the skill on prompts that ought to activate it. Widening the scope or explaining more about when the skill helps is the response there, because missed triggers point to a description that is too narrow.